# Worked example: a morning with imperfect data

This hypothetical morning shows how the daily-production-report skill in Anthropic's Claude for Manufacturing plugin directs Claude to handle four awkward inputs in one report.

**The situation.** A plant runs three production lines, and the export for the third is missing. One machine on the first line is in the plan but has no output data. Many stops in the downtime log carry the reason code "Other". A breakdown from the previous day has been through the `breakdown-diagnosis` skill.

**The missing export.** The report covers the two lines that have data and names the third as missing, because the skill never lets a section quietly shrink. Had last night's export not landed at all, the gap would be reported prominently, and yesterday's data would not be silently reused in its place.

**The machine with no output data.** It is treated as unreported, not as 0% OEE (overall equipment effectiveness). The report names the machine, leaves it out of the averages, and says that it was left out.

**The reason codes.** Codes that are inconsistent or heavily "Other" are a coverage problem. In the skill's words, "That is a finding of its own, not a data-cleaning task." The report states the problem as a finding.

**The breakdown.** This hand-off is Chain 4, "Breakdown to next report", in which the report skill is step 2 and follows `breakdown-diagnosis`. Its Step 7 takes the diagnosis's downtime record into the downtime log and the exceptions without transforming it. The diagnosis stays labelled as advisory unless its contract says that a technician confirmed it.